**When a value in the opening prompt goes stale**

The branch name that an application gave Claude at the start is now wrong. Correcting it in `system` or the first message could invalidate later thinking on a model with preserved thinking, like Claude Haiku 5.5, so both stay untouched. The new value is mentioned once per change and never removed. It rides in the Claude API user message about to be sent, behind any tool results, as a separate text block:

```json
[
  { "type": "text", "text": "Environment update: the current branch is now release-2." },
  { "type": "text", "text": "Run the tests again." }
]
```